**Q: So the Server Card Working Group is basically building the big searchable directory of all MCP servers, right?**

No. A general-purpose registry or catalog of Model Context Protocol (MCP) servers is explicitly out of scope for the MCP Server Card Working Group, because that work is owned by the Registry Working Group. The Server Card group deals with what a Server Card is, the standardized document format it follows, and how a client discovers the card for a given server. If your interest is a registry or catalog that lists MCP servers in general, the Registry WG is the group responsible for it.